Rashid, a systems administrator, labels every terminal tab by hand with the server it relates to. Claude Code keeps changing the label on its tab. He found a setting with "title" in its name, set `terminalTitleFromRename` to `false`, and the tab still changed.

That setting can't solve his problem. In Claude Code, `terminalTitleFromRename` only chooses between two titles: with `true`, the tab shows the session name given through `/rename` or `--name`, and with `false`, it keeps the title Claude Code generates from the conversation. Either way, Claude Code sets the title.

To stop Claude Code from updating the terminal title at all, Rashid should instead set `CLAUDE_CODE_DISABLE_TERMINAL_TITLE` to `1`.